Since identity tokens come automatically to any Google Cloud workload with an attached service account, preparing for Claude API federation comes down to giving the workload the right account; nothing else is enabled at Google. A Google Kubernetes Engine (GKE) cluster does this by turning on Workload Identity and annotating the Kubernetes service account. On App Engine, Cloud Functions, Compute Engine and Cloud Run, a dedicated account is attached straight to the service or instance. For Cloud Run, that means the `--service-account` flag: `gcloud run deploy my-service --service-account inference-worker@my-project.iam.gserviceaccount.com`.